A developer who needs to know which Zoom Phone endpoints exist for outbound calling (24 operations), monitoring groups (9), line keys (3) or IVR (2) can look them up tag by tag in one inventory. Every path listed there is relative to `https://api.zoom.us/v2`. That inventory ships with the Zoom plugin for Claude, found in Anthropic's knowledge-work-plugins repository on GitHub under `partner-built/zoom-plugin`, and its path within the plugin is `skills/rest-api/references/phone.md`.